**Q: Claude can post in my existing Teams chats, but I'd also like it to start a new group chat and reply in channels. What are we missing?**

Posting in existing Teams chats comes from `ChatMessage.Send`, and that's all that scope does. The local Microsoft 365 connector for Claude Desktop splits Teams writing across three scopes. Starting a 1:1 or group chat needs `Chat.Create`, and posting or replying to messages in Teams channels needs `ChannelMessage.Send`. Because each write tool appears only when its scope is in the connector entry's list, ask your administrator to add `Chat.Create` and `ChannelMessage.Send` to the `scope` field and consent them on the app registration.